**A `CLAUDE.md` that imports `AGENTS.md`**

An importing `CLAUDE.md` is a file placed next to a repository's `AGENTS.md` that pulls it in, so the `AGENTS.md` instructions reach Claude Code by way of `CLAUDE.md`. It serves two cases. In the first, you found a `CLAUDE.md` on the project path that Claude reads instead of `AGENTS.md` by default, and you want to keep it. In the second, your session can't load `AGENTS.md` directly. Imports in `CLAUDE.md` are written in `@path` form.